**Where is the button to export organization data in Claude?**

*Primary Owner, Team plan. Where do I click, and does the file download immediately?*

Open Claude in the web app or Claude Desktop, go to Organization settings > Data and privacy, and click the "Export Data" button. The file doesn't download on the spot. Claude processes the export first, which can take a short while, and then emails a download link to the address associated with your account, so check that inbox. The path is the same for Primary Owners on Enterprise plans. Only the Primary Owner of a Team or Enterprise plan can run this organization-wide export.